**Q: Can Claude build me a little water tracker that lives on my iPhone Home Screen? I only see the Claude widget with the chat and camera buttons.**

Yes. Claude for iOS can make custom widgets, a beta feature on the Pro, Max, and Ultra plans. Ask in a chat, for example "Make me a water tracker widget," or pick a template in the Claude app under Settings > Widgets. Once it's made, you add it to the Home Screen of your iPhone or iPad. It won't work in an incognito chat, so use a regular one. The widget you've found, which starts a new chat, dictation, or a photo, is a separate thing from the widgets Claude makes for you.